`gaps` is a field in `history-import-status.json`, written by Claude Desktop 4.16336.0 and later during migration to Claude Enterprise. It lists steps that found something and couldn't migrate all of it, such as a plugin Claude couldn't install or local MCP servers left for **Settings > Privacy > Import**. The value `memory` means some memory stays only in the data of Claude (third-party), the cloud provider app. A `complete` entry can still list gaps, and a later import by the user doesn't remove the step. `null` means an earlier release started the migration and didn't record gaps.